**I administer air-gapped Linux hosts where bubblewrap is vendored under `/opt` and isn't on `PATH`. How does Claude Code's sandbox find it?**

Use `sandbox.bwrapPath` in managed settings. It is a managed-only key, and it applies on Linux and WSL2 only.

```json
{
  "sandbox": {
    "enabled": true,
    "bwrapPath": "/opt/admin/bwrap"
  }
}
```

Place that in `managed-settings.json`. Claude Code uses the path twice: for the dependency check at startup, and each time it wraps a sandboxed command.

The string has to be an absolute path. Claude Code drops a relative one and falls back to looking for `bwrap` on `PATH`, the same lookup it performs when the key is unset.